**Matching a moderation task to the right Anthropic resource**

The choice of resource depends on what is being moderated. A developer concerned with interactions with Claude should read Anthropic's guidance titled "Mitigate jailbreaks and prompt injections". A developer screening the content that users create inside an application has a separate task, which is the subject of Anthropic's content moderation guide. For a sample implementation of content moderation using Claude, the Claude Cookbook has a recipe at https://platform.claude.com/cookbook/misc-building-moderation-filter.